Zoho Sign is a connector listed in the Claude marketplace, where it can be added to Claude. It is built as a server for MCP, and the listing calls it the Zoho Sign MCP Server. According to that listing, the server lets AI assistants manage electronic signatures and document signing workflows using natural language, so a person describes the signing task in ordinary words and the assistant carries it out through the connector.